**Q: When the host asks my bot to unmute, how does a Zoom Windows Meeting SDK app say yes or turn it down?**

The request reaches the audio listener through `onHostRequestStartAudio(IRequestStartAudioHandler* handler)`, and the handler object is what the app answers with. In the Zoom plugin's example, the code confirms that `handler` is non-null and then calls `handler->Accept()`. The alternative is `handler->Ignore()`. Which one to call depends on the app's own logic; the example happens to accept automatically.

```cpp
void AudioEventListener::onHostRequestStartAudio(IRequestStartAudioHandler* handler) {
    std::cout << "[AUDIO] Host requests unmute" << std::endl;
    if (handler) {
        handler->Accept();  // or handler->Ignore()
    }
}
```